Picture a team that runs four workloads on Claude Sonnet 4.6. Its busy chat feature needs quick turnaround, so it gets `low`. Its coding agent, which leans heavily on tools and generates code, gets `medium` for the best mix of speed, cost and performance. A complex reasoning job that values quality over speed or price gets `high`. One task needs the model's top capability whatever the token count, and it gets `max`. Each value goes in the effort parameter, written `output_config.effort` in the Messages API, which controls how many tokens the model spends.